**Claude Tag and connections added mid-session**

Claude Tag (Claude in Slack) isn't told when an admin adds a connection to a service after a thread's session has started. In that thread it won't list or offer the new service, and it may say it doesn't have it, although the connection is usable. You have two options. Ask Claude to use the service by name in the existing thread, or start a new thread, which picks up the connection on its own.